**Q: Where's the switch for the Compliance API on Claude Platform on AWS? I've been hunting for it so I can see Access Transparency events.**

It's in the Claude Console. Start from the AWS Console and sign in to the Claude Console with the Admin role. Open the Compliance page (https://platform.claude.com/data-controls/compliance) and turn on the **Compliance API** toggle.

Your IAM policy has to allow `UpdateComplianceSettings` for that toggle. The `AnthropicFullAccess` policy includes this action. Once the toggle is on, you can read Access Transparency events, which record views of your covered content by Anthropic personnel, from the Activity Feed. Reading takes a separate permission, `ListComplianceActivities`.